The Chat SDK × Claude Managed Agents quickstart (`managed-agents/chat-sdk` in anthropics/claude-quickstarts) can be set up by hand in four commands:

```bash
npm install
cp .env.example .env
npm run setup
npm run dev
```

After copying the file, add `ANTHROPIC_API_KEY` to `.env`, or skip it if `ant auth login` was used. `npm run setup` is a one-time step that creates the agent and its environment, and the IDs it prints get pasted into `.env`. Once `npm run dev` is running, open http://localhost:3000 and ask for a brief on any topic.